A designer who codes is building a border for a yoga instructor's video and needs it to reach the edges exactly. He wonders how big the area he is drawing on really is.

In Zoom Apps SDK camera mode, which overlays graphics on the user's own camera feed, that size is called `renderTarget`. It is the virtual camera frame size, and its default is 1280x720. Camera mode coordinates are raw pixels of this frame.

The camera mode example in the Zoom plugin of Anthropic's knowledge-work-plugins repository reads the dimensions from `config`, the result of `zoomSdk.config()`, and falls back to the defaults when no value is present:

```javascript
const rtWidth = config.media?.renderTarget?.width || 1280;
const rtHeight = config.media?.renderTarget?.height || 720;
```

The example then uses `rtWidth` and `rtHeight` as the width and height in full-frame calls such as `drawParticipant` and `drawWebView`.